**Q: Claude Code keeps retrying on 529 overloads. Where do I check whether the service is down, and where did the spinner tip go?**

Look at the line under the retry countdown. Once Claude Code reveals the reason for the error, and that reason is a 529 overload, the line below the countdown names the place to check service status. On the Anthropic API that is `status.claude.com`. On other configurations it is the provider or gateway host named in the message. The reason for most errors is revealed from the third attempt, or from the final attempt if `CLAUDE_CODE_MAX_RETRIES` allows fewer than three, so the pointer may not show at first. The missing tip is expected: as of v2.1.198, Claude Code suppresses the usual spinner tip during retries.